**Checking whether an MCP add or remove reached the disk in Claude Code**

When Claude Code says a Model Context Protocol (MCP) server "may not have been saved" or "may not have been removed", find out what actually happened before repeating anything. For a server in the `local` scope, change into that server's project directory first, since each project has its own local entries. An add needs repeating when the server turns out to be absent, and a remove needs repeating when the server is still there. The command that gives you this answer is `claude mcp get <name>`.